**Q: Feature parity between cloud and self-hosted in Managed Agents? Short list of gaps, please.**

They aren't at parity. Claude Managed Agents (beta) has four cloud environment features that a self-hosted sandbox lacks, and each stops working once you switch:

1. `file` and `github_repository` session resources. You stage input files and mount your GitHub repository yourself.
2. Repository skill discovery.
3. Environment variable credentials in vaults.
4. The preinstalled runtimes and packages of a cloud sandbox. You get only what your worker, the program running tool calls on your infrastructure, provides.

Platform adds one more gap: on Claude Platform on AWS and Claude Models on Google Cloud (Anthropic managed), self-hosted sessions can't use memory stores.